Qodo Standards is a plugin listed in the Claude marketplace. Its listing describes it as providing "Optional Qodo rules discovery and standards administration workflows." The plugin appears under two categories, Engineering and Code. It includes two skills: `qodo-get-rules`, which retrieves and applies Qodo coding rules, and `qodo-manage-standards`, which handles Qodo Review Standards.